**We removed the scope for the public channel where patient info was posted. I figure Claude Tag's memory is clean now?**

Possibly not. When the channel where Claude Tag (the Claude app for Slack) was turned on is public, any workspace notes Claude saved from it belong to the workspace and remain after the channel's scope is gone. An Owner should check them too. On the **Channels** tab under **Claude's access**, open your workspace's page, choose **View memory files** from its **⋯** menu, and delete every note that contains the protected health information (PHI). The effect is immediate: once a note is deleted, Claude no longer reads it in any channel.